"Custom tier" can mean two things on Claude Platform. As an actual Claude API usage tier, Custom has no monthly spend cap, and the organization arranges its limits with its account team. As a Claude Console label on Claude Platform on AWS and Claude Models on Google Cloud (Anthropic managed), it appears for every organization regardless of usage tier. The Start, Build and Scale caps still apply on those two platforms, although the way spend is counted and the way to raise the cap can differ.